**Blocking Opus subagents with a Claude Code permission rule**

*As far as I know I'd have to block the whole Agent tool. I only want to stop subagents that use Opus. Possible?*

Yes, a rule can target an input parameter. Claude Code 2.1.178 (June 15, 2026) added this syntax for permission rules:

```
Tool(param:value)
```

It matches the input parameters passed to a tool, and the `*` wildcard is supported. For your case, the rule that blocks Opus subagents matches the Agent tool's `model` parameter:

```
Agent(model:opus)
```

Because the match is on that parameter's value, you don't need to block the Agent tool as a whole. The syntax needs version 2.1.178 or later.